**A typo in the subdomain sends an anonymous connection**

Picture a vault credential saved with a misspelled subdomain while the agent declares its MCP (Model Context Protocol) server correctly. Claude Managed Agents goes ahead with the connection attempt anyway, and the attempt carries no authentication, because none of the stored credentials corresponds to that URL. The place to look is each credential's `mcp_server_url`, compared against the `url` in the agent's `mcp_servers` entry.